**Keys of a cached tool object in the Claude API**

A tool object in a Claude Messages API request has `name`, `description` and `input_schema`, and for prompt caching it takes `cache_control` as a fourth key at the same level. Below, `get_time` comes last and is the only tool with the key, yet `get_weather` is cached along with it.

```json
"tools": [
  {
    "name": "get_weather",
    "description": "Get the current weather in a given location",
    "input_schema": {
      "type": "object",
      "properties": { "location": { "type": "string" } },
      "required": ["location"]
    }
  },
  {
    "name": "get_time",
    "description": "Get the current time in a given time zone",
    "input_schema": {
      "type": "object",
      "properties": { "timezone": { "type": "string" } },
      "required": ["timezone"]
    },
    "cache_control": { "type": "ephemeral" }
  }
]
```